# Turn-by-turn walkthrough: a game-master bot on Amazon Bedrock

A text adventure uses Claude on Amazon Bedrock's `bedrock-runtime` endpoint to narrate a long campaign. Each milestone below raises a different requirement.

**Turn 1: setting the rules.** The world's rules go in as system instructions. With the Converse API, they belong in the top-level `system` parameter.

**Turn 40: the tone changes.** The party enters a haunted castle, and the developer wants new narration instructions at that point in the history. Adding system instructions mid-conversation requires the InvokeModel API, so a Converse integration has to move. The model matters too, since only select models accept mid-conversation system messages and Claude Sonnet 5 is not one of them. A bot on an unsupported model can migrate to a supported one or carry the instructions in the top-level `system` field.

**Turn 75: a hard puzzle.** The developer inserts a `role: "system"` message at index 148 of `messages` that sets `output_config.effort`. Per-message effort is a beta with two prerequisites: the request sends the `mid-conversation-output-config-2026-07-01` beta, and the model supports the feature on `bedrock-runtime`. Missing either one can return a 400 error, which here would read `messages.148.output_config: Extra inputs are not permitted`.

**Turn 200: summarizing the story so far.** Compaction on demand lets the bot ask for a summary. It is in beta, works on supported models only, and is called through InvokeModel, not Converse. The summary request carries the `compact-2026-09-04` beta, and the response contains a single `compaction` content block.

**Turn 201 onward.** As long as a request includes that block, it sends `compact-2026-09-04` in the same way as the summary request did.